**Two regions out of three was graded `false`**

Naming Canada and Europe while dropping the United States was enough to fail a generated answer on regional availability, because the reference listed all three regions and the grader treated the full set as critical. The partly correct content did not rescue the verdict, which came back as `false`. This grading came from Claude 3.5 Sonnet, which judged the output of a retrieval augmented generation (RAG) pipeline against reference answers in the recorded run of the Claude Cookbook's RAG guide dated July 2, 2024.